When Claude knows the name and details of an added Drive file but none of its content, the file may exceed Google's export cap of about 10 MB for Docs, Sheets, and Slides. Below that size, Claude gets text: Markdown for a Doc, CSV covering all tabs for a Sheet, and plain text for Slides. Images inside a Doc are left out. This conversion applies to files that a user picks from Google Drive and adds to a Claude chat or project.